The `search` skill in Anthropic's enterprise-search plugin gives Claude tool-specific guidance for its sub-queries, the targeted searches it writes for each connected tool. Cloud storage sub-queries use file query syntax (name contains, full text contains, modified date, file type) and consider both file names and content. Project tracker sub-queries map to task text search plus assignee, date and project filters. CRM sub-queries search across Account, Contact, Opportunity and other relevant objects.